**Troubleshooting: the server is down or unreachable after a Kubernetes upgrade of self-hosted Claude Managed Agents**

*The servers stay stopped after `helm upgrade`.* Check whether the deployment uses autoscaling. The servers were scaled to zero for the maintenance window, and with autoscaling the usual `helm upgrade` leaves stopped servers stopped. Anthropic provides a two-step procedure for autoscaled servers that starts them.

*The migration doesn't progress.* A new release runs its database migration, a schema change, before the server starts. Look in `pg_stat_activity` for a long-running query or transaction, since either can block it. This check belongs before the upgrade command.

*Helm stops waiting on a large database.* When the database exceeds a few gigabytes, the server chart command needs a longer timeout so that Helm waits for the migration. Run it from the new archive's top directory:

```bash
helm upgrade cma-server kubernetes/server/chart --namespace cma-server -f cma-server-values.yaml --wait --timeout 30m
```

*Local clients can't connect.* If you reach the server through `kubectl port-forward`, that command has to be restarted after the upgrade.

*You aren't sure the upgrade worked.* Start a session and ask the agent to run a command. A command that runs means clients may resume sending messages. When the release won't start or the command won't run, troubleshoot the upgrade, and roll it back if you can't fix the cause. A rollback may require restoring the backup, which loses everything written after the backup was taken.